**Which desk analyses are meant to be covered by skills in the sandbox? I assume TCA is one.**

Yes, transaction cost analysis (TCA) is among them. Anthropic's guide "The AI Investment Firm" names five examples of standard trading-desk analyses that traders can run through skills in a sandbox: TCA, markouts, P&L explain, event studies and venue comparison. The guide introduces them with "such as", so they illustrate a desk's standard analyses and do not form a closed list. Traders reach these skills through Claude Code or a lightweight agent app inside the sandbox, and Claude produces the notebook and the charts.